**Can a Claude agent hold on to its reasoning over several turns?**

Yes. On the Claude API, an agent built with thinking (the reasoning Claude does on its way to an answer) can retain that reasoning as a conversation moves from turn to turn. The same agent can also think in the gaps that separate its tool calls. Developers who want to see both behaviors in one working program can build the small inventory agent from Anthropic's thinking examples, where it is titled "Build an agent that thinks across tool calls."